Getting a new pair of tokens for a customer in Claude Platform Linked billing (beta) means proving your app's identity and presenting the current refresh token. Identity comes from `client_id` plus `client_assertion`, a JWT that your identity provider issues for the app's **Expected audience**, with `client_assertion_type` set to `urn:ietf:params:oauth:client-assertion-type:jwt-bearer`. Add `refresh_token` and `grant_type: "refresh_token"`, then POST the JSON over plain HTTP, as the SDKs don't cover this host. In Python, `httpx2.post` works, and `httpx2` comes with the Anthropic SDK. The destination is the token endpoint, `https://auth.claude.com/v1/oauth/token`.